**Fresh install of self-hosted Claude Managed Agents, and nobody has touched the inference settings. Which service is answering the agents, and can that be changed?**

The Claude API is answering them. The server's `inference.provider` setting, which chooses where model calls go, defaults to `anthropic`, and under that value the server authenticates with `ANTHROPIC_API_KEY`.

Four other values send the calls elsewhere. Use `bedrock` for Amazon Bedrock and `vertex` for Claude Models on Google Cloud (Google managed). Use `foundry` for Microsoft Foundry, or `gateway` for a model gateway that you run yourself. The value belongs in the server's settings file, alongside the other settings for that provider. Amazon Bedrock, for example, looks like this:

```yaml
inference:
  provider: bedrock
  region: us-east-1
```